A product owner at a language school asks her developer how well the Claude prompt behind their grammar feedback tool performs. He answers that it "feels solid." She needs something that she can put in a status report.

A prompt evaluation pipeline supplies it. The pipeline is automated testing that produces measurable scores showing how well a Claude prompt handles a variety of inputs. Those scores replace gut feelings and limited manual testing with objective data about performance.

The developer gathers a varied set of student sentences, runs the feedback prompt through the pipeline and reports the scores. Setting this up takes more time and resources than a quick manual check, but the product owner gets a measurement that covers many kinds of input rather than an impression formed from a handful.